**Claude Enterprise organizations and their Admin API credential**

Claude Enterprise (claude.ai) organizations reach the Admin API with an Enterprise Admin API key, which is created in claude.ai. It takes the place of the two credentials that admins of Claude Console organizations obtain with the admin role: the Console Admin API key and sign-in with the `org:admin` scope. With this key, an Enterprise organization can call endpoints such as members, invites and organization info.